**Q: If I require the Claude Code sandbox as an admin, can a repository's own project settings loosen it?**

Not in the four ways that Claude Code 2.1.285 closed off on September 29, 2026. That release changed sandbox settings so that project settings cannot do any of the following:

- widen or turn off an admin-required sandbox
- replace the proxy behind a managed deny list
- extend a strict allowlist
- reopen managed read-denies

For example, a project cannot add entries to a strict allowlist, and it cannot make something readable again after managed settings denied reading it. Developers who find that such a project setting has no effect on 2.1.285 or later are seeing the intended behavior.